A travel-planning app has a Stop button for its itinerary-building agent. A tester presses it two seconds in, before any review could have begun, and is surprised to see an "evaluation ended" entry in the log.

That entry is expected in Claude Managed Agents (beta). An outcome is a task that a separate grader scores against a rubric. Whenever a `user.interrupt` event arrives while an outcome is active, the session emits `span.outcome_evaluation_end` with the result `interrupted`, even if evaluation hadn't started. The app can treat that result as confirmation that the stop took effect.

One exception applies: an interrupt sent while the session is paused at its session budget is accepted and ignored, and the outcome stays active. The Stop button's handler should not wait for an `interrupted` result in that state.